**Flags of the `/demand-draft` command**

The `/demand-draft` command in Anthropic's litigation-legal plugin (claude-for-legal repository) takes a slug and two optional flags:

```
/demand-draft [slug] [--skip-gate] [--version=N]
```

`--skip-gate` bypasses the pre-draft checklist. It is available but logged, and the skill says to use it only when the checklist was run separately and documented. `--version=N` drafts the letter as `draft-vN.docx`. Without that flag, the draft takes the next version number.